**Q: npm packages can state which runtime versions they support. Can a Claude Code plugin do the same, and does it hurt users on old installs?**

Yes to both. In `.claude-plugin/plugin.json`, the `engines` object states which Claude Code versions the plugin works on. Write a semver range under the `claude-code` key:

```json
{
  "name": "deploy-tools",
  "engines": { "claude-code": ">=2.1.400" }
}
```

The field needs Claude Code v2.1.323 or later. Old installs are the catch: versions v2.0.15 through v2.1.75 reject any manifest containing `engines` and report an `Unrecognized key` error. If your plugin has to keep working on that range of versions, leave `engines` out of the manifest.